The Primary Owner of a Claude organization is exempt from SCIM reconciliation, the sync that aligns membership with the Identity Provider (IdP) directory. If the Primary Owner account is absent from the IdP directory, or is not a member of any group mapped to a role, SCIM skips the account when it syncs, and its membership and role are preserved. The exemption applies to the single Primary Owner role only. It does not extend to Owners or Admins. In Claude, SCIM is available on Enterprise plans.